**Questions on untrusted text and safety fixes with Claude's preserved thinking**

These answers cover the Claude API on models with preserved thinking, such as Claude Opus 5.6 and Claude Mythos 5.1, where editing `system`, `tools` or earlier messages can invalidate later thinking blocks.

*How can an application hand Claude an untrusted file without waiting for Claude to request it?*
Declare a file-reading tool, at the start or later through a system message, and have code answer calls to it. Once the next user message is in place, append an `assistant` message with a `tool_use` block, for instance `read_file` with the `id` `toolu_app_agents_md_1`. Immediately follow it with a `user` message whose `tool_result` has that `tool_use_id` and the file's text. Keep the pair, and add another under a new `id` per version.

*A tool result contained injected instructions. Should the block be deleted?*
No, because the matching `tool_use` requires a result. Replace the content with a brief note such as "Removed." Claude may have acted on the injection in later turns, so examine subsequent tool calls and reverse what is necessary.

*What happens to the thinking?*
Every `thinking` and `redacted_thinking` block after the text's first appearance must be deleted, which is all of them when the text was in `system` or `tools`. They may repeat it and can't be read or edited. `"drop_block"` is insufficient, as the blocks would remain in stored history.

*A release withdraws a tool for safety. Do running conversations get the change?*
They should. Leave `tools` and the top-level `system` alone, and append a system message with a `tool_removal` block plus the applicable beta header. A changed safety instruction is appended as a system message.